`client.messages.parse()` is the recommended method for JSON outputs (responses that follow a schema) in the Claude Python SDK. It accepts a Pydantic model as `output_format`. The SDK transforms the model's schema, sends it as `output_config.format`, validates the response, and returns the parsed model in `parsed_output`.

```python
from anthropic import Anthropic
from pydantic import BaseModel


class ContactInfo(BaseModel):
    name: str
    email: str


client = Anthropic()

response = client.messages.parse(
    model="claude-opus-5-6",
    max_tokens=1024,
    messages=[
        {
            "role": "user",
            "content": "Extract the name and email: John Smith (john@example.com)",
        }
    ],
    output_format=ContactInfo,
)

print(response.parsed_output)
```